Because a request still succeeds when the API drops another account's thinking blocks, a success status won't reveal the loss. On the Claude API and Claude Models on Google Cloud (Google managed), a beta header exposes it for Claude Fable 5.2 and Claude Mythos 5.2. Send `thinking-binding-controls-2026-08-01`, then read `input_transformations` in the response, where each block removed for this cause is listed with `reason: "organization_binding_mismatch"`.